On Claude Opus 4.1, the beta header `model-context-window-exceeded-2025-08-26` affects how the Messages API treats a request that might overflow the context window. If the header is absent and the input plus `max_tokens` is larger than the window, Claude Opus 4.1 answers with a 400 error. The field is spelled `maxTokens` in the Java and PHP SDKs and `MaxTokens` in C# and Go. Claude Opus 5.6 handles the same request differently: it accepts it provided the input alone fits in the window.